Credentials work, model access is requested, and a landscaping company's quote writer is ready for its first call to Claude Opus 5.6 on Amazon Bedrock. One item is still missing from the developer's checklist. Claude Opus 5.6 is a Covered Model, a group of models with a data retention requirement that has to be satisfied before any request is sent through Bedrock.

Covered Models require 30-day data retention unless the account qualifies for zero data retention. Without confirmation from Anthropic or AWS, Claude Opus 5.6 runs only in a mode that retains prompts and responses, such as `aws_review`. When retention is off and the account isn't confirmed, Bedrock rejects the requests. The developer turns on 30-day retention by following the instructions on AWS's model card for the model. AWS GovCloud (US) differs: there the model is available only with zero data retention, to eligible customers.